**What does Anthropic keep when Claude returns schema-constrained output?**

*When I use structured outputs, or mark a tool as strict, is anything retained?*

Only the JSON schema is. With structured outputs in the Claude Messages API (`/v1/messages`), your prompts and Claude's outputs are not stored, and the schema is cached for up to 24 hours since its last use. That cached schema is why the feature is rated "Yes (qualified)" for zero data retention (Legacy and Enterprise Frontier Safeguards ZDR): a bounded technical artifact is retained briefly. For HIPAA readiness it is rated "Yes", provided that schema definitions contain no protected health information.

Strict tool use (`strict: true` on tools) runs through the same grammar pipeline, so the same treatment covers it.